While working with a server tool, Claude can write around the tool call, for instance around a web search. That writing can appear in an early `text` block of the response, and it can be JSON itself, so a block that parses successfully is not necessarily the right one. In Claude API requests that set `output_config.format` for JSON outputs and also use server tools, code should take its JSON from the last `text` block.